**Q: Who oversees AI at Advantage Solutions?**

Advantage Solutions, a retail services provider that deployed Claude Enterprise in 2026, stood up an AI office for that purpose. The office reports into a CEO-sponsored steering committee of C-suite executives, which meets regularly to review the portfolio. Going into 2026, the company's AI experiments had run in pockets without a central owner. Chief AI Officer Bethany Miles explained the need this way: "We needed a central force that was actually thinking about where we were spending time and resources, in order to deploy that in the organization." Governance was one of the company's two organizing decisions; the other was sequencing Claude training so that executives went first.